A food truck owner uses a free Claude account for menu wording, supplier news and the occasional long trade article, and she wants her allowance to last through the workday. Free usage limits reset every five hours. Web search (Claude searching the internet) and web fetch (Claude retrieving a page from a URL) both count toward them. Three habits conserve capacity:

- Before asking Claude to analyze a long article by URL, she considers whether she needs the full analysis or just key points.
- She turns web search off in conversations that don't need current information, by clicking the "+" button in the lower left corner of the chat window and then "Web search."
- She reserves web search for queries where up-to-date information is essential.

She can re-enable it anytime. The new Claude experience has no toggle.